The CrowdStrike Falcon Foundry plugin for Claude covers several cross-cutting concerns in addition to building app components. Its security patterns address OAuth scope hardening and input validation. It provides systematic troubleshooting for deploy and manifest errors. It also supplies correct patterns for calling Falcon platform APIs from serverless functions with CrowdStrike's gofalcon and FalconPy SDKs.